**Q: We refresh secrets every quarter. For the Claude Platform MCP tunnel token, is the routine to archive the tunnel and build a new one?**

Use **Rotate token** instead. The tunnel token is the secret your tunnel stack dials in with from inside your network. On the tunnel's detail page in the Claude Console, **Rotate token** in the **Connection** section invalidates the current token and issues a new one. Established cloudflared connections are not severed, so you can rotate, redeploy with the new value, and let the old connections drain.

**Archive** is for retiring a tunnel: it stops accepting connections immediately and permanently. Both actions need the organization's admin role, and every rotation is recorded in the Compliance API activity log. MCP tunnels are in research preview.